A claude.ai user adding QuickDesign as a custom connector keeps authentication on the default OAuth option, and the connector works out the auth setup on its own. It does so by reading `/.well-known/oauth-authorization-server`, an endpoint served by QuickDesign. The flow it discovers is OAuth 2.1, covering QuickDesign login and consent, and it guards the remote MCP server at `https://app.quickdesign.io/api/mcp`.